**Deny rules and critical-path deletions in Claude Code**

A deny rule is a Claude Code permission rule that blocks a command it matches. It works independently of the critical-path check, which inspects `rm` and `rmdir` commands aimed at protected directories such as the filesystem root or your home directory: a matching deny rule blocks the command whether the check recognized it or missed it. One exception applies. A mod that you installed can still approve some of the calls a deny rule matches.